"Building AI agents for financial services", an Anthropic article from October 30, 2025, describes AI agents as autonomous systems that handle long-running, context-heavy tasks with minimal, if any, intervention. It presents them as replacing generative AI tools that depend on constant human input and oversight. The article considers the change especially welcome in finance, where data often lives in fragmented systems. Agents, it says, can ingest information from multiple unrelated sources and process transaction records, market data and regulatory documents.